*New to this. I want Claude Sonnet 5 to operate a desktop app for me. Is that supported, and what exact name am I looking for?*

The feature is called computer use, and Claude Sonnet 5 supports it in two forms:

- the `computer_toolset_20260801` toolset
- the `computer_20251124` tool version

Both are supported on this model, so someone who has only seen the `computer_20251124` name should know that the toolset is available too. Copy the identifiers exactly, date suffix included. For the images you send, computer use on Claude Sonnet 5 works up to a maximum resolution of 2576px / 3.75MP. Should part of your work happen inside webpages, the model also supports the browser use tool, `browser_toolset_20260801`.